When something goes wrong in a Claude Managed Agents session (beta), a Python client following the event stream can print the reason. It should allow for an absent `error` value, substituting a placeholder string so that the attribute lookup doesn't fail:

```python
with client.beta.sessions.events.stream(session.id) as stream:
    for event in stream:
        match event.type:
            case "session.error":
                print(event.error.message if event.error else "unknown")
                break
```

The event type matched here, `session.error`, is how the session announces its errors.